**`display` inside `thinking`: requesting reasoning summaries**

`display` is a field of `thinking` in the Messages API (`display_` in Ruby, `Display` in C# and Go). Claude Opus 4.6, 4.5 and 4.1 summarize their reasoning by default when thinking is on, whereas Claude Opus 5.6 needs the request to ask through this field. In Python:

```python
thinking = {
    "type": "adaptive",
    "display": "summarized",
}
```

The result mixes reasoning summaries with summaries of progress updates, the longer text between tool calls.